A project-level `not_found_error`, sent with HTTP status 404 by the Claude Compliance API, normally reports one of two things: the project ID matches no project, or the project has been deleted. There is one exception. The Compliance API does not return every project in the new projects experience, so the same error can come back for a project that is still there. The response alone therefore does not prove that the project was deleted.